**Geometry estimate, claude-for-manufacturing plugin: do I have to fill in who approved it and when?**

Yes, as soon as the status is anything other than `draft`. In the geometry estimate contract of Anthropic's claude-for-manufacturing plugin, `approval.by` and `approval.at` are both required whenever `approval.status` is not `draft`, so they apply to a `declined` estimate as much as to a `confirmed` one. `approval.by` is a string or null and names the estimator who ruled. `approval.at` is a timestamp with a time zone, or null, following rule 4 of the plugin's handoff contracts. While the estimate remains a draft awaiting the estimator's review at Gate 3, both fields may be null, as they are in the contract's worked example.